**Q: My understanding is that you can make software with Lovable just by talking to it, without hiring developers. Have I got that right?**

A: Yes. Anthropic's Problem Solvers page, where founders who build on Claude talk with Anthropic engineers, says that Lovable lets anyone build software through conversation, with no engineering team required. It also reports fast early uptake: millions of people were already on the platform two months after launch. Lovable's co-founder and CEO is Anton Osika, who, according to Anthropic, thinks that moving fast and doing it right are the same job.